An oceanographer on a research vessel codes over a slow, metered satellite link and wants Claude Code to spend the connection on her actual requests.

The environment variable `CLAUDE_CODE_DISABLE_NONESSENTIAL_TRAFFIC` fits. Any non-empty value, such as `1`, disables Claude Code's nonessential network traffic: auto-updates, telemetry, error reporting, the `/feedback` command, Claude-drafted feedback, release notes, the PR and MR status badge checks, and availability checks such as the fast mode check.

```bash
export CLAUDE_CODE_DISABLE_NONESSENTIAL_TRAFFIC=1
claude
```

There is a cost to weigh first. The variable also disables feature-flag fetching, which makes Remote Control and the other features that need feature-flag fetching unavailable. Back in port, she has to unset the variable to allow the traffic again, because a value of `0` or `false` still disables it.